**I've seen "Diligence" listed as one of the four Ds. Is it a single check, or does it break down further when automating a business process?**

It breaks down into three kinds. In the 4D Framework (Delegation, Description, Discernment and Diligence), as taught in Claude Academy's AI Fluency for Small Businesses course, automating a business process calls for planning Creation Diligence, Deployment Diligence and Transparency Diligence. Planning for all three is one of the stated goals of the course's lesson "Tying it all together". That same lesson names concrete Diligence habits: review outputs before they reach customers, be honest about the role AI plays, and give customers a clear path to a human.